**Telling Claude Code which launcher to use for Claude Desktop on 3P**

An administrator who wants Code sessions in Claude Desktop on 3P to start through a particular corporate launcher identifies that launcher in Claude Code's managed settings. That step carries a risk, since newly added managed settings can take the place of Claude Desktop's policy, including its sandbox, so the "Add a key to Claude Code managed settings" procedure applies. The launcher can be named in two ways: with the `processWrapper` setting, or with the variable `CLAUDE_CODE_PROCESS_WRAPPER` inside the `env` block.